`GET https://api.anthropic.com/v1/compliance/apps/chats/files/{file_id}/content` returns the content of a Claude Enterprise chat file through the Compliance API. It is sent with a Compliance Access Key in `x-api-key` and with `anthropic-version: 2026-10-21`. The curl command below fetches an ID from a message's `files` array. IDs from `generated_files` use `generated-files` in place of `files` in the path.

```bash
curl --fail-with-body -sS \
  "https://api.anthropic.com/v1/compliance/apps/chats/files/claude_file_01UaT9wBcDfGhJkLmNpQrSv7/content" \
  -H "x-api-key: $ANTHROPIC_COMPLIANCE_ACCESS_KEY" \
  -H "anthropic-version: 2026-10-21" \
  --output "dashboard_mockup_v1.pdf"
```